# Updating a Claude API cost estimate for the October 7, 2026 changes

Three changes from October 7, 2026 affect a spending forecast for the Claude API. Each belongs on its own line of the estimate.

**Cache reads on Claude Sonnet 5.5.** With prompt caching, a cache read is the reuse of prompt content that was cached earlier. On Claude Sonnet 5.5 its price fell from $0.20 USD to $0.10 USD per million tokens, or from 0.1x to 0.05x the base input price. A workload that reads 500 million cached tokens on this model therefore pays $50 for those reads where it paid $100 before. Cache writes and all other prices stayed the same, so only the cache read line changes. Because the price of a cache read differs by model, the $0.10 figure must not be copied into rows for other models.

**Token counts on Claude Haiku 5.5.** Measurements taken on Claude Haiku 4.5 understate the token count for the same text on Claude Haiku 5.5 (`claude-haiku-5-5`), whose tokenizer turns identical text into more tokens. Measure representative prompts again on the new model. While doing so, expect different-looking responses: adaptive thinking is on by default for Claude Haiku 5.5, and a response can open with `thinking` blocks. Those blocks carry no text unless `thinking.display` is `"summarized"`, so set that value if you want to read them during testing.

**Plan credits.** Claude Max, Ultra, and Team plans now include monthly API credits. A developer or team on one of these plans should claim the credits and record them in the forecast alongside expected API usage.